A support tool that logs safety declines from a model such as `claude-opus-5-6` does not need to parse the reply text. The Claude API reports the kind of refusal and an explanation as structured fields, which Python code reads once it has verified that the response really is a refusal and that the details exist:

```python
details = response.stop_details
if response.stop_reason == "refusal" and details:
    record = {"category": details.category, "explanation": details.explanation}
    print(record)
```

The object supplying those fields is `stop_details`, and it accompanies responses whose `stop_reason` is `"refusal"`.